**Three sources of work to shut off before restoring**

Work reaches a self-hosted Claude Managed Agents deployment from workers you run yourself, from applications calling the server, and from the component that launches sandboxes. All three are halted before you restore the database. For the third, Docker Compose users stop the service named `sandbox`, while Kubernetes users set every `cma-dispatcher` Deployment to 0 replicas. Kubernetes has a catch: pods that are already up continue to run afterward, which means a suspect sandbox has to be stopped individually.